On Microsoft Foundry (hosted on Azure), fallback credit has beta status and is reached through the Messages API. It covers Claude Opus 5.5, Claude Opus 5, Claude Sonnet 5.6 and Claude Sonnet 5.5. With the feature, a refused request returns a token, and a retry on another model that includes the token as `fallback_credit_token` is billed as if the conversation had always been on that model. A valid beta header, such as `fallback-credit-2026-07-01`, is required.